# Reviewer's Briefing: Checking a Draft Valuation

Anthropic's anthropics/financial-services repository states that its agents draft analyst work product for review by a qualified professional, and that nothing in it is investment advice. A reviewer can test a draft against the valuation-methodologies reference of the initiating-coverage skill in the equity-research plugin.

**Is there a range?** The instruction is to "Always present a valuation range, not a point estimate." Look for a bear case on conservative assumptions, a base case describing the most likely scenario, and a bull case with optimistic assumptions for revenue growth and margins.

**Were the deal multiples handled with care?** Precedent transactions analysis draws valuation multiples from past acquisitions of similar companies. In applying them, the analyst should have weighted recent deals more heavily, adjusted for differing transaction rationales, and compared market conditions then with conditions now. The reference also suggests considering adjustments for whether the buyer was strategic or financial, whether one party or several bid, whether high synergies commanded a premium, whether the market was bullish or bearish (with its level of M&A activity), and how old the deal is, since older transactions are less relevant.

**Does the result pass the five sanity checks?**
1. Historical multiples: the current valuation is compared with history to see whether it is in line.
2. Peer comparison: any premium or discount to peers is tested for justification.
3. Implied growth: the growth that the market is pricing in is identified.
4. Implied returns: the internal rate of return (IRR) from current price to target price is worked out.
5. Market cap analysis: the total market capitalization is checked for sense.